**We installed Claude Desktop on Windows with the old `.exe` installer, and Claude won't run shell commands in tasks. What's wrong?**

The legacy `.exe` install doesn't include the virtual machine that Claude Desktop on third-party (3P) runs for tasks. What that costs you depends on the version. Before Claude Desktop 20.10192.0, a Windows device with that install can't run tasks. In 20.10192.0 or later, tasks do run, but Claude can't run shell commands in them or create Word, Excel, PowerPoint or PDF files, and it writes Markdown, HTML or CSV instead. The fix is the `.msix` package: use it for new installs and move existing `.exe` devices over to it so that Claude can run shell commands in tasks.